Specification and SDK evolution is a headline workstream of the MCP Apps Working Group, which maintains the official extension for interactive user interfaces over the Model Context Protocol (MCP). The group's charter (initial version 2026-05-21) gives it the status In Progress. It covers protocol alignment, capability negotiation, versioning, and maintenance of the `@modelcontextprotocol/ext-apps` SDK. Its champions are @idosal, @liady and @ochafik, the three leads of the group.